Claude's earlier reasoning can add input tokens to a request on the Claude API without being shown to the developer a second time. Thinking blocks read from the prompt cache are counted as input. They enter the cache indirectly: a breakpoint set further along in the conversation caches the preceding content, thinking included. The breakpoint has to sit on some later content, since a thinking block itself can't carry `cache_control`.